**Q: I've taught clinic for years and I'm wary of AI research tools. As I understand it, research-start only gets students pointed in the right direction and makes no claim to be complete. Fair?**

That is accurate. The research-start skill in the legal-clinic plugin of Anthropic's claude-for-legal repository lists its own limits. It does not provide authoritative citations, explicitly by design, so the student verifies every cite before using it. It does not replace legal research: it accelerates the "where do I start" phase, and the research remains the student's. The roadmap likewise says it does not replace Westlaw, which has the actual cases. Completeness is not guaranteed either, since the roadmap is a starting set of leads and research may reveal sources it missed.